Some mornings the occupancy email from an airport parking operator goes out with yesterday's figures. The agent is set for 6:00, and a separate mailer assumes that it began on the dot.

Scheduled deployments in Claude Managed Agents (beta, `managed-agents-2026-04-01`), which create sessions on a cron schedule, do not start exactly at the listed times. `upcoming_runs_at` reflects the exact configured schedule, but execution is jittered to distribute load: up to 15% of the interval between runs, floored at 5 seconds and capped at 9 minutes. A daily job hits the cap, and so does an hourly one, which can fire up to 9 minutes late. For a ten-minute interval, 15% is 90 seconds.

A downstream deadline should not assume the listed timestamp. The mailer can follow the created session through its event stream or webhooks and send once the work is done.